To get a board summary from Claude Code, a user might type "Summarize the board [board URL]". A diagram request could read "Create a flowchart for the login flow", while development tasks can be phrased as "Extract specs from the board" or "Review PR 123 on the board". These four examples are suggested in the Claude marketplace listing for the Miro plugin.